Members of a coworking space log in to the desk-booking site with their Claude accounts, then meet a second form asking them to type their name and email address by hand. The developer added it because the login seemed to deliver neither.

Two scopes, the values that an app lists in the `scope` parameter, remove the need for the form. In signing in with Claude (in beta), `email` puts the person's email address in the ID token, and `profile` puts the person's name there. Neither stands alone: each needs `openid`, the scope that produces an ID token identifying who signed in. The desk-booking site should send this `scope`:

```
openid email profile
```

A site that needs only the name can request `openid profile`.